**Which logs should I pull when a request through a Claude Enterprise MCP tunnel fails, and how far back?**

Pull the last 15 minutes from both the tunnel client and the proxy. On Helm, using your own install name if it differs from `mcp-tunnel`:

```bash
kubectl -n mcp-tunnel logs -l app.kubernetes.io/component=gateway -c tunnel-client --prefix --tail=-1 --since=15m
kubectl -n mcp-tunnel logs -l app.kubernetes.io/component=gateway -c mcp-proxy --prefix --tail=-1 --since=15m
```

On Docker Compose, from the deployment directory:

```bash
docker compose logs --since 15m tunnel-client
docker compose logs --since 15m mcp-proxy
```

These instructions cover a research preview tunnel in claude.ai only when it's on release 3.0.0 or later.